# Questions and answers: surprising session counts on Claude Code self-hosted runners

In a Claude Code self-hosted environment (public beta for Team and Enterprise plans), the runner executes cloud sessions on your hosts and counts them in Prometheus. `sessions_started_total` records spawns, while `sessions_completed_total`, `sessions_failed_total` and `sessions_interrupted_total` record endings.

**Why did `sessions_interrupted_total` grow faster on our older runners?**
Check the version if you set `--kill-session-after-min`. Before v2.1.260, every session that reached that limit was terminated by the runner and counted in `sessions_interrupted_total`. From that version on, a release at the limit counts as completed, and the interrupted counter takes a session that was still on the runner when the `SELF_HOSTED_RUNNER_MAX_LIFETIME_GRACE_MS` grace window after the limit ended.

**Our `post-session` hook said `interrupted`, but the completed counter went up. Which one is wrong?**
Neither. They classify clean handoffs by different rules. The hook's `CLAUDE_RUNNER_EXIT_REASON` variable gives `interrupted` for a release, for a startup timeout, for a server deassign, and for an archive or delete that the poll noticed first. The counters file those events under `completed`, since the runner handed the slot back cleanly.

**Can we still compare the two totals?**
A direct reconciliation of hook receipts against `sessions_completed_total` undercounts completions, so expect the figures to disagree.

**Why does `sessions_started_total` never build up into a large total?**
That is expected on a one-shot environment, meaning `--capacity 1` with the default `--drain-grace-sec 0`, where each runner exits moments after its one session ends. The counter increments at spawn and can be scraped for the whole life of the session, so it appears reliably. What it tells you there is nearer to "sessions currently running" than to a cumulative count.